**`Content-Length: 0` in Archive Session Thread requests**

`Content-Length: 0` is a header that appears in two of the three example requests for Archive Session Thread, the Managed Agents beta endpoint that archives a session's thread with a `POST` and no body.

```bash
-H 'Content-Length: 0'
```

The Claude API example includes it, and so does the Google Cloud (Anthropic managed) example. The Claude Platform on AWS example leaves the header out.